**Q: Our sessions fell off sharply and I can't tell whether visitors really left or our tracking broke. Which skill in PaidSync's Google Analytics plugin helps, and what does it look at?**

Use `ga4-traffic-drop-diagnosis`, part of the Google Analytics Skills by PaidSync.ai plugin in the Claude marketplace. The skill finds why sessions, users or key events dropped in Google Analytics 4 (GA4). It addresses your question directly, since it examines whether the fall is a real drop or broken tracking. It also identifies the exact day the drop started and which channels, devices, countries and landing pages carry it, and it considers consent and tag changes.